**`SingleSelectEnumSchema`**

`SingleSelectEnumSchema` is a TypeScript union type from SEP-1330, a Model Context Protocol (MCP) proposal created on 2025-08-11. It combines the two enum varieties in which only one value can be selected: the untitled one, without display names for values, and the titled one, with them.

```typescript
export type SingleSelectEnumSchema =
  UntitledSingleSelectEnumSchema | TitledSingleSelectEnumSchema;
```

Both members have `type: "string"` and accept optional `title` and `description` fields. The definition reflects the design as accepted, and the current MCP specification is authoritative.